**I'm the developer assigned to automate tagging of our claude.ai projects. What does the Claude Enterprise organization itself need to have set up before my Admin API calls make sense?**

Apart from your API credentials, two things. First, the organization needs access to project tags, which are in beta for Claude Enterprise. Second, it needs a tag key, the category that reports group by, such as `cost_code` or `team`. An organization owner creates the tag key in claude.ai, on the tags page (https://claude.ai/admin-settings/tags) under **Organization settings**. If you aren't an owner, ask one to create the categories you need. Once a tag key exists, your system can set each project's value for it through the Admin API.